**Which rate-limit headers work unchanged on Claude's OpenAI-compatible endpoint?**

*Our backoff code tracks remaining quota, reset times and the retry hint. Before I trial Claude through the OpenAI SDK, what do I have to rename?*

Nothing among those. The OpenAI SDK compatibility layer of the Claude API, which serves calls from official OpenAI SDKs, fully supports these five headers:

- `x-ratelimit-remaining-requests`
- `x-ratelimit-remaining-tokens`
- `x-ratelimit-reset-requests`
- `x-ratelimit-reset-tokens`
- `retry-after`

Renaming is needed only if you also read the limits. `x-ratelimit-limit-requests` and `x-ratelimit-limit-tokens` are not returned, and their values are in `x-ratelimit-requests` and `x-ratelimit-tokens`.